**Skill updates in Cowork: one step with Undo**

Updating a skill from a file card or a skill proposal in Cowork became a one-step action in Claude Desktop v1.44121.1 (2026-09-02). The update applied directly and showed an Undo toast, a brief notification offering to reverse it, in place of the earlier confirmation dialog. Where a confirmation still appeared, its Update button was the pre-selected action.